On an onboarding tool that sets up new repositories, reviewers keep rejecting the agent's attempts to open the real `.env` file. They want the agent to learn at that moment that a sample file exists, and the developer is considering a separate chat message after each rejection.

Claude Managed Agents lets the explanation travel with the rejection. The `user.tool_confirmation` event, which a client sends to answer a paused tool call, accepts an optional `deny_message` when `result` is `"deny"`:

```json
{ "type": "user.tool_confirmation", "tool_use_id": "sevt_def456", "result": "deny", "deny_message": "Read .env.example instead" }
```

The agent receives that text as the rejected tool result, which gives it what it needs to adjust its approach. The developer adds a text box beside the Reject button and sends its contents in `deny_message`, omitting the field when the reviewer types nothing.